Does zero data retention (ZDR) cover the folders of instructions, scripts, and resources that Claude uses through the API? It does not. Data for a Skill is kept as the standard policy describes, because this feature falls outside ZDR eligibility. The feature in question is Agent Skills on the Claude API, and its release status is stable.